`console\.log\(` is the regex pattern in `warn-console-log`, an example rule that comes with the hookify plugin in anthropics/claude-plugins-official. It appears in the rule file's YAML frontmatter as follows:

```yaml
pattern: console\.log\(
```

Two characters carry a backslash: the dot between `console` and `log`, and the opening parenthesis at the end. With both escaped, the pattern matches the literal text `console.log(`.